**Freeing the slot, however the job finishes**

An elevator-maintenance firm allows one background analysis per building at a time. Its code releases the building's slot on success and on cancellation, but jobs that crash or run out of time hold the slot forever.

Each analysis is a workflow run in Claude Managed Agents (beta): one execution of a program the agent wrote to run many agents. A running run ends when its workflow completes, when it fails, when its lifetime passes, when the agent stops it, or when the session is archived. All five endings produce `workflow_run.status_ended`, which is always the last of the run's `workflow_run.*` events.

The firm can therefore release the slot in a single handler for that event, whatever the outcome. The same handler then reads `result` to record how the run ended: `completed`, `stopped`, or `error` with a type such as `timeout_error`.